**I always figured the sharpest screenshot is the right screenshot. For a Claude Opus 4.8 computer use agent, shouldn't I just send the maximum size every time?**

Not by default. In Anthropic's internal computer use testing for Claude Opus 4.8, images sent at 1080p struck a good balance between performance and cost, and that is below the 2576px / 3.75MP maximum. When a workload is particularly cost-sensitive, 720p and 1366×768 are cheaper choices that still perform strongly. Treat these sizes as candidates rather than a final answer. Run your own tasks at each resolution, compare the results and the cost, and keep the setting that suits your use case.